**Per root cause, what goes in the workshop postmortem?**

Four things. The postmortem-report skill in Anthropic's "Ship Your First Managed Agent" workshop (anthropics/cwc-workshops) asks for a timeline given in UTC, the evidence that proves the cause, what was ruled out, and the fix. The set is required for each root cause, so a report that finds two separate causes needs two timelines, two bodies of evidence, and so on. The skill's stated goal for the whole document includes letting an engineer check every claim.